The head of IT at a regional bank is tired of opening rooms one at a time. He asks his engineer whether Zoom lets them read and change room configuration for the account as a whole.

The Zoom Rooms Account endpoints handle account-level configuration. The Rooms reference in the Zoom plugin for Claude (`anthropics/knowledge-work-plugins`) lists four of them, two for the account profile and two for the account settings:

```
GET   /rooms/account_profile    getZRAccountProfile
PATCH /rooms/account_profile    updateZRAccProfile
GET   /rooms/account_settings   getZRAccountSettings
PATCH /rooms/account_settings   updateZoomRoomAccSettings
```

Neither path takes a room ID, unlike `/rooms/{id}/settings`, which addresses a single room. The engineer reads the current profile or settings with `GET` and applies changes with `PATCH`, both against the base URL `https://api.zoom.us/v2`. Before writing code, she looks up the exact scopes on each operation's Zoom API Hub page.